An ID with the prefix `ocon_` in Claude Platform OAuth (beta) identifies a recorded link to your app. The link may join a customer's Claude organization to a user profile, your own record for that customer. It may instead join a person's Claude account to your app. Both records are called connections: the first is a customer's connection, and the second is a sign-in connection.